**Only the person who set up Claude Tag can override its triage calls, right? I didn't configure it.**

That's not the case. Anyone in the escalations channel can correct a severity or an owner that Claude Tag assigned, and anyone there can change when Claude alerts a person. You don't need to be the teammate who sent the original triage instruction. To fix a severity or an owner, reply in the escalation's thread with the correction. If you want the correction to apply to the channel going forward, ask Claude Tag to remember it.